# Comparing the two licenses in the Claude for Legal contributor agreement

A Contributor who signs the Claude for Legal Individual Contributor License Agreement v2.2 grants two licenses. Both go to Anthropic, PBC and to recipients of software that it distributes. A "Contribution" is original work intentionally submitted for inclusion in, or documentation of, products that Anthropic owns or manages, and those products are the "Work."

| | Section 2: Grant of Copyright License | Section 3: Grant of Patent License |
|---|---|---|
| Shared terms | Perpetual, worldwide, non-exclusive, no-charge, royalty-free | Perpetual, worldwide, non-exclusive, no-charge, royalty-free |
| Revocability | Irrevocable | Irrevocable "(except as stated in this section)" |
| Permitted acts | Reproduce, prepare derivative works of, publicly display, publicly perform, sublicense, and distribute | Make, have made, use, offer to sell, sell, import, and otherwise transfer |
| Object of those acts | The Contributions and such derivative works | The Work |

The patent grant has a limit on its scope. It reaches only patent claims that the Contributor can license and that are necessarily infringed by the Contribution alone, or by the Contribution combined with the Work to which it was submitted.

Section 3 also contains a termination rule. Suppose that an entity institutes patent litigation against the Contributor or any other entity, alleging that the Contribution or the Work constitutes direct or contributory patent infringement. Any patent licenses granted to that entity under the agreement for that Contribution or Work then terminate as of the date the litigation is filed. A cross-claim or counterclaim in a lawsuit counts as such litigation.

Outside the license granted, the Contributor reserves all right, title, and interest in the Contributions, and the agreement says that the Contributor's rights to use them for any other purpose do not change.